`thinking: {type: "disabled"}` works on Claude Opus 5 only when effort is `high` or lower; combined with `xhigh` or `max`, the Claude API returns a 400.

```json
{"thinking": {"type": "disabled"}}
```

Without that setting, thinking is on: leaving `thinking` out of the request is equivalent to sending `{type: "adaptive"}`. Claude Opus 5 supports the full effort ladder through `max`, and it never returns raw thinking tokens.